**Stopping new personal accounts versus moving existing ones on a Team plan**

Preventing new personal Claude accounts from being created on a company domain is possible on a Claude Team plan, where the admin can verify the domain and block such sign-ups. Pulling in personal accounts that people opened earlier is a different matter: on Team, that happens only when each person chooses to migrate their own account. The admin-driven claim and migration of existing accounts is called domain claiming, and it is supported on Claude Enterprise plans only.